**Timeline: a STEP-only line moving through Path C1**

This sequence follows a quote line through step 7 of the `rfq-to-quote` skill in Anthropic's Claude for Manufacturing plugin. The customer sent a STEP file and no drawing.

**Classification.** The line is C1. If a drawing had come with it, the line would be C2, built from that drawing, because the drawing is the geometry.

**Warning on the line.** Claude states that STEP import through the connector is unverified, having never been run in the repo. The warning appears every time.

**Import.** With Fusion connected, the file goes into a new document, with an integrity check of bodies and sketches before and after. Nothing is sketched or extruded, and the customer's geometry is unchanged.

**Reading.** Bodies, bounding box, volume and faces are read read-only. Holes, pockets and faces recognised from those faces are readings for the estimator to confirm at Gate 3. Every datum is `inferred`, as a STEP file identifies none.

**Tolerances.** None are read. Each feature gets a null `tolerance` and `reading_basis: unreadable_flagged`, and `unreadables` records the gap: *"no tolerance in the STEP file; ask the customer for the drawing or a tolerance spec."* Intake carries that question to the customer. Nominal geometry and typical values are never used as substitutes.

**Emission.** The estimate carries `origin: customer_step` and `cad_backend: fusion`.

**If the import fails or Fusion is not connected.** Claude first tries "C1: STEP read without CAD (unverified)", reading the file as text for product name, units and any overall extents and cylindrical faces' radii it gives. Each value cites the file and entity number, missing values are not estimated, and every row is labelled unverified with `origin: customer_step`, `cad_backend: none`, `document_integrity: not_applicable`. Next comes a hand-entered feature list (`origin: hand_entered`), and last, a labelled skip of step 7.